While adapting a sample for an account opening form, a web developer sees that some boxes are hidden from the helping agent and others are not, and he wants to know how the page decides which. In the quick start of the Zoom plugin's Form Completion Assistant guide, part of Anthropic's knowledge-work-plugins repository, the answer has two parts. The settings given to the Zoom Cobrowse SDK include a `piiMask` object with `maskType` set to `"custom_input"` and `maskCssSelectors` set to the CSS selector `".pii-mask"`. Then each sensitive input carries `class="pii-mask"`, so the selector matches it and the field is hidden from support agents.

```javascript
piiMask: {
  maskType: "custom_input",
  maskCssSelectors: ".pii-mask"
}
```

```html
<input name="accountNumber" class="pii-mask" placeholder="Bank Account Number">
```

To hide another field on his form, he adds the same class to its input.